Kofi runs the login service behind a university library's Model Context Protocol (MCP) server. Students want to connect with all kinds of AI tools, and he was about to design his own format for apps to describe themselves.

A standard already covers this. In MCP authorization (version 2026-07-28), both MCP clients and authorization servers SHOULD support OAuth Client ID Metadata Documents for client registration. A client uses an HTTPS URL as its identifier, and the URL serves a JSON document with its metadata.

The two requirement levels differ. Supporting the mechanism is a SHOULD. Once an MCP implementation supports it, though, it MUST follow the requirements of the IETF draft "OAuth Client ID Metadata Document", draft-ietf-oauth-client-id-metadata-document-00. Kofi therefore abandons his custom format and implements that draft, available at https://datatracker.ietf.org/doc/html/draft-ietf-oauth-client-id-metadata-document-00.